**Claude Code Security webhook activity types in the Compliance API**

`claude_code_security_webhook_created`, `claude_code_security_webhook_updated`, `claude_code_security_webhook_deleted` and `claude_code_security_webhook_secret_updated` are four activity types returned by the Claude Compliance API activity feed, `GET /v1/compliance/activities`. Together they track Claude Code Security outbound webhooks, recording in turn a webhook's creation, update, deletion and signing-secret rotation. All four objects include the required fields `actor` and `webhook_id`. Each also has a `scan_project_id` field, which is optional and may be null.